A bare `byte[]` or `Stream` is enough to upload to the Claude Files API from C#, since either converts implicitly to the type that `FileUploadParams.File` expects. Stating that the file is called `invoice.pdf` and has the content type `application/pdf` takes an explicit object:

```csharp
FileMetadata meta = await client.Files.Upload(new FileUploadParams
{
    File = new BinaryContent
    {
        Stream = File.OpenRead("invoice.pdf"),
        FileName = "invoice.pdf",
        ContentType = new("application/pdf"),
    },
});
```

That type is `BinaryContent`, with `FileName` and `ContentType` as the two properties to set. Calling `client.Files` without a beta header, as here, requires Anthropic C# SDK 12.41.0 or later.